**Timeline: How OpusClip's revenue team came to Claude Code**

OpusClip is an AI video clipping platform that more than 16 million creators and media companies use to turn long-form content into short-form social video. Anthropic's customer case study lists it as a North American software startup and gives the following sequence for its go-to-market (GTM) team.

**Before Claude Code.** Franz-Josef Schrepf, Head of Enterprise Revenue and Partnerships, managed six sales and customer success reps. "I could sit in on maybe two or three calls per week," he said. Preparing a renewal took hours of manual work per account, and context was spread across five or six tools.

**By September 2025.** Schrepf had specified a GTM software stack covering revenue intelligence, sales engagement, data enrichment, signal providers and CRM middleware. Together the tools would have cost six figures, taken months to roll out, and overlapped significantly between vendors.

**October.** Schrepf began experimenting with Claude Code. OpusClip's engineers were already using it, but no one had brought it to the GTM side.

**The deciding transcript.** Once the team started feeding in call transcripts, Claude Code surfaced a customer who had tried to upgrade their plan six times in two weeks and kept being routed incorrectly by OpusClip's support chatbot. That customer signed a $20K annual plan the same day. After the routing issue was fixed, the channel generated more than $200K in additional pipeline.

**The ROI calculator.** Weeks of internal attempts at a return-on-investment calculator had failed. Schrepf gave Claude Code transcripts of internal meetings and asked it to design one for live sales calls. It produced a spreadsheet calculator within 60 minutes, which unblocked five enterprise deals in its first month.